**The full `webhook.ts` channel server in Claude Code**

The complete `webhook.ts` sample is a TypeScript channel, meaning an MCP server that pushes outside events into a Claude Code session. It packs three extensions into one file: a reply tool so Claude can send messages back, sender gating so only allowed senders get through, and permission relay so tool approval prompts can be answered remotely. The file doesn't stand alone, because it depends on the project setup and the `.mcp.json` entry created in the initial one-way webhook receiver walkthrough. Channels are in research preview, and Team and Enterprise organizations must explicitly enable them.